`res.status(200).send()` is the first statement in the `/webhook` route of the Zoom plugin for Claude's quickstart for Realtime Media Streams (RTMS). The quickstart marks this ordering as critical: the webhook handler must answer with HTTP 200 immediately, before any processing takes place. Only after that call does the example read the event and payload from the request body.

```javascript
// CRITICAL: Respond 200 IMMEDIATELY before any processing!
app.post('/webhook', (req, res) => {
  res.status(200).send();  // FIRST!

  const { event, payload } = req.body;
  // ...
});
```